**scvi-tools training that doesn't converge**

The troubleshooting guide in the scvi-tools skill of Anthropic's Bio-Research plugin (anthropics/knowledge-work-plugins) lists three causes for training that doesn't converge: insufficient epochs, poor hyperparameters or data issues. It suggests training longer, for up to 400 epochs, and checking the training curves by plotting the ELBO values stored in `model.history` for the training and validation sets against the epoch.

```python
model.train(max_epochs=400)

import matplotlib.pyplot as plt
plt.plot(model.history['elbo_train'])
plt.plot(model.history['elbo_validation'])
plt.xlabel('Epoch')
plt.ylabel('ELBO')
plt.legend(['Train', 'Validation'])
```